**Can I switch off an Anthropic API key for a while without getting rid of it?**

I have a key used by a batch script that I want to pause. I might need it again next week, so I'd rather not replace it.

Yes. The Claude API has a Disable API Key endpoint, listed under the beta organization endpoints, that turns one of your organization's API keys off until it is enabled again. You call it with `POST /v1/organizations/api_keys/{api_key_id}/disable`. Because the key stays off only until someone enables it again, this endpoint fits a temporary stop like yours. While the key is off, requests made with it are refused, so your batch script won't be able to use it in the meantime.